**Enforce verdicts** and **Allow for your organization** are the two levels of off for Inference hooks, the Claude Enterprise feature that sends prompts and tool calls to an AI security server for verdicts. The first pauses enforcement, and the second also makes the settings unavailable. Neither one erases the setup: the endpoint configuration, custom headers and signing secret are all retained.